# Glossary: five terms used in signing in with Claude

Signing in with Claude is a beta feature of Claude Platform that tells an app who a person is. Its endpoints, parameters, and behavior can change during the beta. These terms come up when building or reading an integration.

**Discovery document.** The configuration that signing in with Claude publishes at `https://identity.anthropic.com/users/.well-known/openid-configuration`. Its `issuer` field holds `https://identity.anthropic.com/users`.

**`jwks_uri`.** The discovery field that points to the signing keys, with the value `https://identity.anthropic.com/users/jwks.json`. An app downloads the keys from that address. Pasting them into the app's code or configuration as fixed values is the practice to avoid.

**`nonce`.** A random value that the app adds to its authorization request and that `auth.claude.com` sends back inside the ID token, the token that identifies the person who signed in. The value can be 512 characters long at most. Sending it is recommended rather than required, but an app that sends a `nonce` has to check the one that comes back.

**Pairwise `sub`.** The kind of `sub` (subject) claim that an app gets in its ID tokens. The discovery field `subject_types_supported` names two subject types, `public` and `pairwise`, yet the `sub` delivered to an app is pairwise in every case.

**Public client.** One of the two client types an app can have. It sends no client assertion, and `client_id` is the single client authentication parameter in its requests. A public client is free to start sign-in with a standard authorization request or with a pushed one. The word "public" here describes the app, which makes it a different thing from the `public` entry in the subject type list: a public client, like any other app, receives a pairwise `sub`.